**Q: My Claude Messages API call came back with `pause_turn`. I've been handling it like a finished answer and the results look incomplete. What should I be doing?**

Continue the turn. A `stop_reason` of `"pause_turn"` means the API paused a long-running turn, which is different from `"end_turn"`, where the model reached a natural stopping point. To continue, send the response back as-is in another request to POST `/v1/messages`.

"As-is" matters here: pass the paused response back unchanged instead of editing or trimming it. The Messages API is stateless for multi-turn conversations, with prior turns supplied through the `messages` parameter, so resuming is a step your code takes.